**A one-liner that outgrew its line**

Release manager Fatima started with a short command for her agent. Over months it gained pipes, nested quotes and a dozen options, and now even she needs several attempts to get it right.

In an Agent Skill, a one-off command written directly in the `SKILL.md` instructions works well for invoking a tool with a few flags, for example:

```bash
npx eslint@9 --fix .
```

Her command has passed that point. The test is whether it is hard to get right on the first try. Once it is, a tested script in the skill's `scripts/` directory is more reliable. Fatima moves the logic into a script, tests it, lists it in `SKILL.md`, and replaces the long line with a short call that uses a path relative to the skill directory root:

```bash
bash scripts/validate.sh "$INPUT_FILE"
```